Late results, in async tools on the Claude Messages API, are `tool_result` blocks sent for an earlier call that was answered with `status: "running"`. After Claude ends its turn with such a call open, there is no `wait` call to answer. The application waits until one of the running calls has a result, then sends it in a `user` message. Claude may respond with tool calls or end its turn once more. The message holds tool output, so it must not count as the user's approval of a risky call.